Ingrid, a site reliability engineer, hears in chat that a bug in her team's `deploy-helper` plugin for Claude Code has been fixed. She installed it from the team's own marketplace, the git-hosted catalog that lists the plugin, and her copy still misbehaves. She is considering removing it and starting over.

She only needs to ask for the release. In her shell she runs:

```bash
claude plugin update deploy-helper@your-marketplace
```

The command refreshes the marketplace and then installs the new copy, on one condition: the plugin's version has to have changed. If the author sets `version` in `plugin.json` and pushed the fix without incrementing it, Ingrid keeps the old copy and sees `<name> is already at the latest version (1.0.0).`